# Troubleshooting: package and runtime checks for the Anthropic SDK for Google Vertex

When a TypeScript or JavaScript project has trouble with `@anthropic-ai/vertex-sdk`, these checks establish whether the package and the environment are the right ones.

**The project is meant to call api.anthropic.com.** `@anthropic-ai/vertex-sdk` gives access to the Claude API by way of Google Vertex AI. A project that calls the direct Claude API at api.anthropic.com should use `@anthropic-ai/sdk`.

**The code runs inside a Jest test suite.** Jest is supported from version 28 onward, with the `"node"` environment. The `"jsdom"` environment is not supported at this time, so tests that use the SDK belong in the `"node"` environment.

**The code runs in a React Native app.** React Native is not supported at this time.

**The code runs on Deno.** Confirm that the version is v1.28.0 or higher and that the import uses the `npm:` prefix:

```js
import { AnthropicVertex } from "npm:@anthropic-ai/vertex-sdk";
```

**The compiler or runtime may be too old.** Compare the project with the supported versions:

| Tool or runtime | Supported |
|---|---|
| TypeScript | 4.5 or later |
| Node.js | 18 LTS or later, non-EOL versions (not yet at end of life) |
| Deno | v1.28.0 or higher |
| Bun | 1.0 or later |
| Nitro | v2.6 or greater |
| Jest | 28 or greater, `"node"` environment |
| Cloudflare Workers | supported |
| Vercel Edge Runtime | supported |

**The runtime is not in the table.** Interest in another runtime environment can be registered on GitHub, either by opening an issue or by upvoting one that already exists.